A restaurant reservation bot on Claude Sonnet 5 turns reasoning off for short exchanges and makes the model call its table-lookup tool whenever a guest names a date. The developer wants to run the same Messages API code on Claude Opus 5.6.

Both habits have to change. Thinking can't be disabled on Claude Opus 5.6, so the request should omit `thinking` or set its type to `"adaptive"`. Lowering the effort level is the way to get less thinking.

Forcing a tool call is also unavailable on Claude Opus 5.6. The bot should use the `tool_choice` type `auto`, which is the default, or `none`, and ask for the table lookup in the prompt.

A third difference needs no code to trigger it: Claude Opus 5.6 has a lower default effort than Claude Sonnet 5.